**Worked example: changing and clearing rates in Claude for Manufacturing**

An estimator at a plant that has already run the `onboarding` skill of the Claude for Manufacturing plugin writes, "update our labour rate," and types a new figure. The skill handles this as a reconfiguration, a re-run that touches only what changed and never wipes unrelated configuration.

1. **Scope.** Claude is to re-run Step 10, the step that captures commercial rates, for the labour rate alone. Steps 1 to 9 are not repeated. "Change our margin" and "our burden went up" work the same way for their own rates.
2. **Environment check.** A rate can instead be set in an `MFG_*` environment variable. Were that true of the labour rate, it could not be changed from the chat. Claude would state by name that it is set in the environment and that the variable is the place to change it.
3. **Draft.** In this example the rate is not in the environment, so its current state appears beside the proposed value in the approval draft's internal rates section. Current against proposed must be shown before any change, because silent overwriting is forbidden.
4. **One appearance.** The typed figure is shown in that section only. It stays out of the sentence asking for the yes, the confirmation after the write, the setup summary, the config profile page and the gaps list. Claude checks the reply for a stray rate number before sending and rewrites it if one turns up.
5. **Write.** After a yes, only the `### Commercial rates` section is written.

Later the estimator says, "remove the labour rate." Following the same explicit yes, the rate becomes **not set**, and Claude is to say which lines it will block from then on.